A missing "Export data" button in Settings > Privacy can have a simple cause for a member of a Claude Team or Enterprise organization: personal chat exports depend on an organization-level switch. Only after an Owner or Primary Owner enables "Allow members to export their own data" can members export their chats, so asking an owner about its status is the recommended step.